**The second of four browser calls throws an error**

Take a turn from Claude's browser use tool (`browser_toolset_20260801`) with `navigate`, `left_click`, `type` and `screenshot`, where the click can't be completed. Your application still returns four results. `navigate` reports its normal outcome. `left_click` is marked `is_error: true` with text that describes what went wrong. `type` and `screenshot` aren't attempted; both are marked `is_error: true` and read `Not executed: an earlier action in this turn failed.` Stopping at the first failure while answering the remainder is the halt rule.